`aws-external-anthropic:UpdateMemoryStore`, rather than `CreateMemoryStore` or `DeleteMemoryStore`, is what AWS IAM checks on Claude Platform on AWS for these routes inside a memory store:

```text
POST   /v1/memory_stores/{id}/memories
POST   /v1/memory_stores/{id}/memories/{id}
DELETE /v1/memory_stores/{id}/memories/{id}
POST   /v1/memory_stores/{id}/memory_versions/{id}/redact
```

They create, update and delete a single memory and redact a memory version. As a result, a deny on `Delete*` leaves memory deletion and version redaction possible, and a deny on `Create*` leaves memory creation possible.